**Per-command timeouts: what they protect**

A per-command timeout gives each command from the Claude API bash tool (`bash_20250124`) a deadline. It protects the persistent session, the single bash process that the application keeps alive across tool calls. That session marks the end of a command's output by printing a unique sentinel line. If a command never completes, such as one waiting for input, the sentinel never arrives and the session stays blocked forever. Every command needs a deadline for this reason.